Six Bash command patterns make up the tool list of the Claude Code command that commits, pushes and opens a pull request in the anthropics/claude-code repository. In the order they are written, they are:

```
Bash(git checkout --branch:*)
Bash(git add:*)
Bash(git status:*)
Bash(git push:*)
Bash(git commit:*)
Bash(gh pr create:*)
```

Each has the same shape: the word `Bash`, then a command ending in `:*` inside parentheses. All six appear in the frontmatter field named `allowed-tools` in `.claude/commands/commit-push-pr.md`.